To try out a Slack channel inventory tool, a developer at a fintech firm reuses an API key from another project. The first call to the Claude Tag API returns `403` with the code `organization_level_scoped_api_key_required` and this message:

```text
this API takes a scoped API key that is bound at the organization level
```

The problem is the kind of key. The Claude Tag API accepts an Enterprise Admin API key that belongs to the organization as a whole, and what the developer sent isn't one. The fix is to ask the organization's primary owner for such a key and send it in the `x-api-key` header.

Requests also need the beta header `anthropic-beta: experimental-claude-tag-2026-10-21`, and the API is available to Claude Enterprise organizations only.